The Anthropic Terraform provider's docs warn about credentials on the machine where Terraform runs. Provisioners, `external` data sources, and other providers can all read the Anthropic credentials found in the environment and in `~/.config/anthropic`. The advice that follows from this is to run only configurations and modules that the user trusts.